**What exactly did Cognition's CEO say about Claude and long-running tasks?**

In Cognition's Q&A with Anthropic, CEO Scott Wu drew a contrast with other models. He said that with a lot of models, you generally see them get confused or forget what they were doing after enough time. His words about Claude were: "Claude models have been ahead of the curve at being able to follow through and consistently work on a longer-running task." Wu listed this as the first reason Claude suits the autonomous, long-horizon work that Cognition routes to it for Devin, its AI software engineer.